Right after opening a Claude Code session, a site reliability engineer named Aiko notices a shell command running in the background. She hasn't typed a prompt yet, and the only recent change is an add-on she installed yesterday.

One part of a Claude Code plugin behaves this way: the monitor. Monitors are background shell commands that Claude Code starts on its own at three moments: when the session starts, when plugins are reloaded, or the first time a named skill runs. No request from Aiko is needed at session start.

Monitors run with her full user permissions, and Claude Code runs them outside the sandbox. Her permission rules and the sandbox cover the tool calls Claude makes, so they don't restrain a monitor, which is code the plugin runs by itself. Aiko should review a plugin's source before she installs it.